Every question to a ski resort's trail-conditions bot resends the same long resort description, and its developer suspects that reusing this repeated text would speed up replies. She wants to test that single hunch, not audit the whole system.

Her idea is caching, and on the Claude API it can be tried first, without a complete latency optimization procedure. The cheapest route that can see a caching change is to time one request shape. She runs the current setup and the changed one in the same run, interleaved, on the same tasks, with the cache warm. If replies stay slow because the seconds are spent somewhere caching can't reach, a measured number is what shows her that, rather than an argument against trying. A timing says nothing about quality, so the change still has to pass the bot's eval, its quality test, before she calls it a win.